# Which prompt and tool list does a live conversation get during the fix?

Repairing the code behind a thinking block error raises a question about chats that are still open. The reference point for each one is its most recent request that the Claude API accepted. Preserved thinking's prefix check validates a thinking block against the content before it, and this rule is one step in making an integration append-only. For each running conversation, continue sending the `system` and `tools` from that last successful request.